A bucket refused in `transcripts_storage` makes the Admin API's External Storage attach request return a 400 error with nothing changed, so any `safeguards_storage` sent alongside it stays unattached. For customer-owned storage under Enterprise Frontier Safeguards (beta), the next step depends on the error. Contact your Anthropic account team if `check` is `already_registered` or the error says storage can't be attached for transcripts yet. The `transcripts_support` check has its own handling. For any other check, fix what its `message` describes and send the request again.